A bug report arrives from someone whose application runs on JRuby: the Claude API client gem fails as soon as it is loaded. The contributor triaging issues sees that CI is green and is tempted to close the report.

CLAUDE.md in anthropics/anthropic-sdk-ruby tells her to take it seriously. The `anthropic` gem supports Ruby 3.2+, and users also run it on Ruby 4 (Prism) and JRuby, which CI doesn't cover. A passing build therefore says nothing about those two runtimes.

Both have broken on load-time edge cases before. The guide names two kinds: bytecode precompilation of unusual syntax, and constant resolution during `require`. Its instruction to contributors is to "keep load-time code boring and take reports from those runtimes seriously." She keeps the issue open and looks at the code that runs when the gem is required.